**When the internal network uses public IPv4 ranges**

Some organizations number their internal network with public IPv4 ranges, which collides with Claude Code's sign-in refusal of gateways that resolve to public addresses. They can still run a Claude apps gateway by listing a single range that contains the users' machines and the gateway together, and Claude Code reads the match as evidence of an internal gateway. Most deployments avoid the issue with a private address reachable internally or through a VPN. A network that suits neither approach is a case for the Anthropic account team. Settle the gateway's address first, and pick its hosting location afterward.